**Q: I've worked my way up to the MCP quiz in "Claude with Amazon Bedrock" on Claude Academy. A colleague told me it's the last test and that it's a long one. Should I block out an hour?**

No, your colleague is mistaken on both points. The Quiz on Model Context Protocol (MCP) takes about 6 minutes, and it is quiz 7 of 8 in the Claude Academy course "Claude with Amazon Bedrock". The eighth and last quiz is the final assessment, which comes after the Agents module. From the MCP quiz, the next lesson is "Claude Code in action". The six earlier quizzes cover working with the API, prompt evaluations, prompt engineering, tool use, Retrieval Augmented Generation and features of Claude. The course also offers a completion badge.